**An edited skill file that users never see**

An admin edits or deletes an admin-provisioned skill file, yet open panes of the Claude add-in for Excel, PowerPoint, Word or Outlook go on using the old version, and no warning reaches the logs. This persists until each pane loads again. The cause, in Claude for M365 deployed through third-party platforms, is a hash left untouched in the bootstrap endpoint's `skills` array: every change to the file needs a matching update of the entry's `sha256`.